# Worked example: from one entry to everyone a decision answered

An administrator at a Claude Enterprise organization calls List Connector Request Requesters, the Claude API endpoint that lists who asked for one directory connector. It is in the beta Connectors API, which is closed to Claude Platform (Claude Console) organizations and to organizations with HIPAA readiness enabled. One entry in the `data` array looks like this, with placeholder values:

```json
{
  "actor": {
    "email_address": "email_address",
    "name": "name",
    "type": "user_actor",
    "user_id": "user_id"
  },
  "created_at": "2019-12-27T18:11:19.117Z",
  "directory_connector_id": "directory_connector_id",
  "resolution_id": "resolution_id",
  "resolved_at": "2019-12-27T18:11:19.117Z",
  "resolved_by": {
    "email_address": "email_address",
    "name": "name",
    "type": "user_actor",
    "user_id": "user_id"
  },
  "status": "approved",
  "type": "connector_request_requester"
}
```

The `type` is always `connector_request_requester`. `actor` is the member who asked, `created_at` is the RFC 3339 time of the request, and `directory_connector_id` names the connector. The `status` and `resolved_at` fields show that the request was approved and when.

Here `resolved_by` is a member, described only by user ID, name and email address. When an Admin API key made the decision, the field identifies that key by its ID instead. It is null in the same cases as a Connector Request's `resolved_by`.

The administrator now wants everyone whom this approval covered. All entries answered by one decision share its `resolution_id`, a value prefixed `rsln_`, so the administrator stores it in `RESOLUTION_ID` and filters on it:

```bash
curl -G https://api.anthropic.com/v1/organizations/connector_requests/$DIRECTORY_CONNECTOR_ID/requesters \
    --data-urlencode "resolution_ids[]=$RESOLUTION_ID" \
    -H 'anthropic-version: 2026-10-21' \
    -H 'anthropic-beta: ce-connectors-2026-09-16' \
    -H "Authorization: Bearer $ANTHROPIC_API_KEY"
```

The `resolution_ids[]` parameter accepts at most 100 values. The result covers the current members whose requests that decision answered, newest first.